Three analysts at a mid-market private equity firm each review incoming deals, and their write-ups look nothing alike. One checks criteria that another skips, and every memo has its own layout. The managing director who reads them all wants consistent results without explaining the house rules again for each deal.

One lesson in Anthropic's on-demand webinar "Claude for Investing Teams" deals with this problem. The webinar lists among the things viewers will learn "How to encode your screening criteria and memo formats once so the whole team gets the same output". Two things are encoded: the criteria used to screen deals and the formats used for memos. The work is done a single time, and the purpose is matching output for everyone on the team.

She and her analysts can watch the session at claude.com/resources/webinars/claude-for-investing-teams, where deal screening is also among the workflows demonstrated live.